The quality-assurance agent is part of Brand Voice, a plugin in the Claude marketplace. It validates two kinds of material against brand standards: content and the brand guidelines themselves. Its description says to use it to check compliance, consistency, completeness and open question coverage before output is finalized.